**Briefing: the Kolena plugin in the Claude plugin marketplace**

Kolena is the name of a plugin in the Claude plugin marketplace, and its listing is at claude.com/marketplace/plugins/kolena. The maker is also named Kolena: the "Made by" field on the listing gives that name. Alongside it, the listing carries the label "Anthropic verified," and a "Plugin source" field offers a link marked "View source."

The plugin's stated purpose fits in one sentence: "Run documents through your Kolena Agents from a conversation, follow processing, and read the results, using your own Kolena sign-in and permissions."

That description names three activities, all concerned with documents:

- **Running.** The user sends documents through Kolena Agents, starting from a conversation. The wording "your Kolena Agents" refers to the user's own agents in Kolena.
- **Following.** The user can keep track of the processing of those documents.
- **Reading.** The user can read the results that come out of the run.

One condition covers all three activities. According to the listing, the plugin works with the user's own Kolena sign-in and the user's own Kolena permissions.

Two organizations therefore appear on the listing in different roles. Kolena made the plugin, and Anthropic's name appears in the verification label.